**4–6 million unidentified patients per year**

An estimated 4–6 million Texas patients each year qualify for an evidence-based intervention and are never identified. Preventable deaths, avoidable complications and added strain on the healthcare system follow from that gap, in a state where nearly every county has some critical shortage of physicians. Both the estimate and the shortage claim come from Anthropic's customer case study about Qualified Health, a healthcare AI platform, and the University of Texas System.